The operations lead at a small design studio manages a Claude Team plan. Two colleagues run scripts that call Claude without a chat window, and one of them reports a much smaller monthly allowance for that work than the other. The lead suspects a billing mistake.

Seat type is the thing to check. Their scripts draw on the monthly Agent SDK credit, which covers Claude Agent SDK usage and the non-interactive `claude -p` command in Claude Code starting June 15, 2026. On the Team plan, a Standard seat comes with a $20 monthly credit and a Premium seat comes with $100. Each eligible user claims their own credit, and it can't be pooled or transferred, so the colleague on a Premium seat cannot pass part of the $100 to the one on a Standard seat.